**Which hostnames and URL patterns mean I'm on the Google-run version of Claude?**

Claude Models on Google Cloud (Google managed), where Google operates Claude models within Google Cloud's Agent Platform, receives requests at one of these Agent Platform hosts:

```text
aiplatform.googleapis.com
aiplatform.us.rep.googleapis.com
aiplatform.eu.rep.googleapis.com
{region}-aiplatform.googleapis.com
```

The path offers two further signs. It contains `.../publishers/anthropic/models/{model}`, so the model is named in the URL, and its ending is either `:rawPredict` or `:streamRawPredict`, the second being the streaming endpoint. A request sent to `claude.googleapis.com` is going to the other offering, Claude Models on Google Cloud (Anthropic managed).